**Q: Building a cache layer for Claude calls in PHP. Can middleware answer from my cache without the request ever going out?**

Yes. In the Anthropic PHP SDK, a middleware receives the request and a closure named `$next`, and `$next` is what runs the remaining middleware and sends the request. If you already hold a response, such as a cached one, return it and leave `$next` uncalled.

How often you call `$next` decides what happens:

- **Zero calls:** the response you return is used, which is your cache hit.
- **One call:** the request is forwarded, which is your cache miss.
- **Several calls:** follow-up requests are sent, which is how you could build a custom retry.